The router in a publishing house's manuscript tool has sent one thread through Claude Opus 5, then Claude Sonnet 5.5, then Claude Fable 5.1. The next stop is Claude Opus 5.5. The developer checks only the most recent model and keeps separate compatibility lists for Amazon Bedrock and Microsoft Foundry.

One list is enough, because the rules for which Claude model reads another's thinking blocks (resent earlier reasoning) are the same on every platform. Moving a conversation between accounts or platforms has additional account rules.

Checking only the last model is not enough. Look up each model in the history against the destination. Here, Opus 5.5 reads Opus 5's blocks and Sonnet 5.5's blocks, and it can't read Fable 5.1's. The API drops the Fable 5.1 blocks for that request without an error, so the code still sends the full history.